**I want my Anthropic federation rule to trust exactly one Compute Engine service account. There seem to be two ways to match the subject, and I can't tell which one is intended for Google.**

Go with `claims.sub`. A federation rule in Workload Identity Federation controls which Google-signed identity tokens get exchanged for Claude API access tokens, and for Google it should match the subject exactly. Enter the service account's complete numeric unique ID:

```json
"match": {
  "audience": "https://api.anthropic.com",
  "claims": {
    "sub": "104892101234567890123",
    "email": "inference-worker@my-project.iam.gserviceaccount.com"
  }
}
```

The other option, `subject_prefix`, should never be used for Google tokens. Google's IDs have no stable prefix, and a prefix with a trailing `*` matches arbitrary service accounts from every Google Cloud project.